# Design note: storing an organization inventory from the Compliance API

**Goal.** Keep a local table of the organizations under the parent organization. The Compliance API's List organizations endpoint, `GET /v1/compliance/organizations`, supplies exactly that list.

**Request headers.** The client sets `anthropic-version`, a string header, on each call. The endpoint also defines a second string header, `x-api-key`, which is optional.

**Columns.** The table mirrors the four fields of an organization object.

- `uuid` is the primary key, since it is the organization's unique identifier and arrives in UUID format.
- `name` is stored as the display text for the organization.
- `created_at` is parsed as an RFC 3339 timestamp that records when the organization was created.
- `organization_type` is a nullable text column, because the field is optional and can be null.

**Why the type column is not a closed enum.** Three values are defined: `claude_enterprise`, `claude_team` and `claude_platform`, which correspond to Enterprise, Team and Claude Console organizations. An organization of any other kind has null. The set is also open to growth, as more values can be added. A column constraint that permits only the three known strings would reject a row as soon as a new value appeared, so the column accepts any text.

**Reporting rule.** Reports group organizations into four buckets: Enterprise, Team, Claude Console and Other. Null goes into Other, and so does any string that the client doesn't recognize, because an unrecognized value is meant to be treated as null would be. A row with no `organization_type` field lands in Other as well.